The test suite for a crossword-clue generator is meant to run silently. Its developer switched SDK logging off and supplied a custom logger as well, but a notice about an outdated setting still prints on each run.

```typescript
const client = new Anthropic({
  logger: logger.child({ name: "Anthropic" }), // logger is a pino instance
  logLevel: "off"
});
```

In the Anthropic TypeScript SDK, `'off'` means no log messages, yet deprecation warnings are exempt and can appear at every log level. Warnings about a deprecated model or a deprecated `thinking` setting are written with `console.warn`. They take that route even when the client has a custom logger such as pino, so neither `logLevel` nor the logger's own level governs them. The thing to examine is the model name or `thinking` setting used in the request.